One coding agent that can switch between Claude models should not use a single hard-coded level for token spending. Both Claude Sonnet 4.6 and Claude Sonnet 5.5 are recommended to start agentic coding at `medium`, although the Claude Sonnet 5.5 advice applies to well-specified tasks, and harder or longer ones call for `high`. With Claude Opus 4.7 the recommended opening level is `xhigh`. All of these values belong to the effort parameter, which Messages API requests carry in `output_config.effort`.